A developer building a hotel concierge chatbot got tired of uploading the whole chat on every turn and switched to message threads, a beta feature of the Claude Messages API that keeps a conversation on the server for a short time. The first request worked. The second failed with a 400, because the shared request builder still attached the concierge instructions and the booking tool definitions.

In a message thread, `system` and `tools` belong on the create request only, the one with `"thread": {"type": "create"}`. Any `cache_control` placed on them travels with them on that first request. Continue requests, which carry `"thread": {"type": "continue", "previous_message_id": "<previous response id>"}`, leave both fields out entirely. Even sending them as `null` is a 400, so the builder has to drop the keys. Every request still needs the beta header `message-threads-2026-08-12`.